**Finding a failed request, reaching a customer's devices**

When a request fails, a developer wants to know which one it was and the reason. When a device or API lives inside a customer's network, a developer needs a way to connect to it. A Claude marketplace listing says users can ask Claude for both of these things, identifying the exact failed request with its cause and connecting to those devices or APIs, through the ngrok plugin.